# Decision guide: a Claude Code project or a neighboring feature?

Several Claude Code features let more than one session work at the same time, so wanting parallel work is not enough reason to create a project. A project (public beta on Pro, Max, Ultra, Team and Enterprise plans) is distinguished by two things: Claude starts and tracks the sessions, called threads, in your place, and every thread begins from the same instructions.

**You want to hand over a stream of related tasks and have Claude run them.** Use a project. You give it the work, and it uses your own GitHub access and connectors.

**Your whole team should be able to assign and steer work in Slack.** Use Claude Tag, which is Claude in your team's Slack channels, on Team and Enterprise plans. Anyone in a channel can give it work, everyone there sees and steers it, and it relies on connections an admin set up for that channel.

**You prefer to launch local sessions yourself and watch them together.** Use agent view, a screen that tracks several local sessions side by side. Starting each session and giving it its task remains your job.

**You have a single task to split up from the terminal.** Use an agent team: one terminal session that starts teammate sessions for that task.

**You have a side task inside one session.** Use a subagent. It works in its own context window and returns a summary to the session it runs in. A project's threads are whole sessions that report to the project conversation, and a thread can use subagents itself.

**You only need to group chats and reference files.** A classic project, the earlier kind in claude.ai chat and Cowork, does that, without threads or a Project coordinator.